Working with AI raises two different kinds of question: whether to use AI for a piece of work in the first place, and how to make each everyday exchange with it effective. The 4D Framework for AI Fluency assigns a loop to each. Higher-level choices about when AI should be used belong to the pairing of Delegation and Diligence, called the Delegation-Diligence loop. Daily interactions belong to the pairing of Description and Discernment, called the Description-Discernment loop.